**Timeline of a Zoom Client View startup**

The Zoom plugin's Client View skill lays out seven steps that take the Zoom Meeting SDK for Web from a loaded page to a joined, full-page meeting. Every step is a call on `ZoomMtg`, the global singleton behind Client View. Because its API is callback-based, the later steps are nested inside the callbacks of earlier ones.

1. **Compatibility.** `ZoomMtg.checkSystemRequirements()` checks the browser.
2. **CDN path, optional.** For China or custom hosting, the app calls `ZoomMtg.setZoomJSLib('https://source.zoom.us/{VERSION}/lib', '/av')`.
3. **WebAssembly.** `ZoomMtg.preLoadWasm()` and then `ZoomMtg.prepareWebSDK()` preload the modules.
4. **Language.** `ZoomMtg.i18n.load('en-US')` loads language resources, and `ZoomMtg.i18n.onLoad()` takes the callback that holds everything after it.
5. **Initialization.** `ZoomMtg.init()` runs inside that callback. Its single required option is `leaveUrl`, a string giving the URL to redirect to after the user leaves.
6. **Joining.** `ZoomMtg.join()` runs inside the `success` callback of init.
7. **Post-join operations.** Once the join succeeds, the app can call `ZoomMtg.getAttendeeslist({})` and `ZoomMtg.getCurrentUser()`. The success callback of the latter finds the user at `res.result.currentUser`.

At step 5 the skill's example also passes two optional settings along with both callbacks:

```javascript
ZoomMtg.init({
  leaveUrl: '/meeting-ended',
  patchJsMedia: true,
  disableCORP: !window.crossOriginIsolated,
  success: () => {
    console.log('SDK initialized');
    // ZoomMtg.join() is called here
  },
  error: (err) => console.error('Init failed:', err)
});
```

For events, Client View uses `inMeetingServiceListener()`.